`user.tool_confirmation` is the Claude Managed Agents (beta) event that settles a tool call paused for approval. Its `tool_use_id` identifies the call, and its `result` is either `"allow"` or `"deny"`. In Python, for a tool-use event named `event`:

```python
confirmation = {
    "type": "user.tool_confirmation",
    "tool_use_id": event.id,
    "result": "allow",
}
```

When the call came from a subagent in a multiagent session, the payload looks the same. The server works out the subagent's thread from `tool_use_id`, so `session_thread_id` is left out.